A high school teacher preparing a genetics lesson wants to correct her students' assumption that inherited conditions are too uncommon to matter much. Professor Daniel MacArthur of the Centre for Population Genomics, a joint initiative of the Garvan Institute and the Murdoch Children's Research Institute, offers a useful number. Genetic disorders such as muscular dystrophy and cystic fibrosis are individually rare, he said, but collectively they affect about one in every 17 Australians. For the second half of her lesson she can use his account of why diagnosis is hard: each disorder is caused by just one or two genetic changes somewhere in a person's genome, and genetic diagnosis means finding those one or two changes among the millions of DNA differences present in everyone's genome.